The previewed event's `id` is the sole identifier on the preview events of Claude Managed Agents event deltas (beta). Neither `event_start` nor `event_delta` has an `id` or `processed_at` of its own, unlike persisted events. The shared value appears under a different field in each place:

* `event.id` on the `event_start`
* `event_id` on each `event_delta`
* `id` on the buffered `agent.message`

These three always line up, so a client uses the value to tie a preview to its finished message.